Permission errors at runtime are the result when a generated AWS resource is misnamed in Anthropic's archived Long-Horizon Coding Agent Demo, because its IAM policies cover only names matching `canopy-*`. Names such as `canopy-projects-table` and `canopy-create-project` fall inside that scope, and the CDK stack follows the same pattern as `canopy-app-stack`. Hence the rule in ONBOARDING.md that every generated resource begins with `canopy-`, after the Canopy app that the agent builds.